**`veth+` in the ping-blocking rules: what to write in its place**

`veth+` matches the pods' network interfaces in the rules that drop pings from self-hosted Claude Managed Agents sandboxes on Kubernetes:

```bash
iptables -w -t mangle -I PREROUTING 1 -i veth+ -p icmp --icmp-type echo-request -j DROP
ip6tables -w -t mangle -I PREROUTING 1 -i veth+ -p ipv6-icmp --icmpv6-type echo-request -j DROP
```

Look up the real prefix with `ip link` and substitute it for `veth`. When the interfaces have a `master`, like `cni0` on k3s, that name replaces all of `veth+`. Use the rules when a ping between sandbox pods gets answered. Run them on each sandbox node and at every boot, then ping again and expect `100% packet loss`.